**Where a client finds the permission decision for a custom tool call**

Each time a Managed Agents agent on Amazon Bedrock calls a custom tool, the server makes a permission decision and reports it in `evaluated_permission` on that call's `agent.custom_tool_use` event. The rule being evaluated can be `always_allow`, `always_ask` or `auto`, with `always_allow` as the default. The Anthropic Terraform provider exposes it as `tools.custom.permission_policy` on the `anthropic_beta_bedrock_agent` resource.

```terraform
tools = [{
  custom = {
    name              = "get_weather"
    permission_policy = { auto = {} }
  }
}]
```